After changing the model behind an IT helpdesk agent, a developer notices that the little remarks between diagnostic steps no longer appear as text. Employees now wait in silence while the agent checks accounts and devices.

That symptom is one of three cases that call for progress updates, Claude's short notes between tool calls on what it found and does next. The cases are:

- An agent interface goes quiet during long runs of tool calls.
- The product needs a status line for each step, with no reasoning on screen.
- The model was switched, and notes between tool calls stopped showing as text.

If the new model is a supported one, such as `claude-opus-5-5` or `claude-fable-5-1`, the fix on the Messages API is to set `thinking.display` to `"updates"`, send the `thinking-display-updates-2026-08-18` beta with each request, and display thinking blocks that have text. This setting is in beta.